**Avoiding a broken build or corrupted comment in an MCP charter**

Comments can damage a Model Context Protocol (MCP) group charter, which is an `.mdx` file, in two ways. Using an HTML comment makes the MDX build break. Letting a `{/* */}` comment run over several lines means it gets corrupted by this command:

```
npm run format
```

To stay clear of both problems, an author working from the MCP charter template has two options for its `{/* */}` guidance comments: remove them, or keep them exactly as the template has them.